**Our MCP Working Group is winding down. Can the Lead just declare it closed?**

The Lead can propose it but cannot decide it alone. Under SEP-2149, the Final governance proposal for Model Context Protocol groups created on 2025-01-15, either a Working Group (WG) Lead or a Core Maintainer proposes retirement and gives a rationale. Approval from a Core Maintainer or Lead Maintainer is then required.

Two other situations also lead to retirement. A WG is retired when it has had no active work for a sustained period, and when it has completed all of its planned deliverables. If your group has shipped everything it set out to produce, it fits the second case.